# Design note: weighing what a Claude Code plugin runs and what it costs in tokens

Two questions are worth answering before a plugin joins your Claude Code setup: what it will run, and how many tokens it will add. The plugin details pane in the terminal helps with both.

**What it runs.** A plugin can run hooks and MCP servers, which is the reason to read the pane before installing. Besides the description, the pane can show a **Will install** list covering commands, agents, skills, hooks, and MCP and LSP servers. That list isn't guaranteed. A plugin from a local or custom marketplace can display `Components will be discovered at installation` instead.

**What it adds to context.** For plugins in Anthropic's official marketplace, `claude-plugins-official`, the pane can show **Last updated** and **Context cost**. The cost has two token estimates:

- **Every turn** is the amount the plugin adds to each message you send.
- **When invoked** is the amount its skills and agents add once Claude loads them.

To see these estimates, run `/plugin` and open the plugin from the **Marketplaces** tab.

**What activation can cost once.** Some installs end with `Run /reload-plugins to apply.`, and Claude Code then performs the reload on your behalf. If that reload would invalidate the prompt cache, Claude Code warns you and keeps the plugin pending. You can override this with `/reload-plugins --force`, which activates the plugin for the price of one uncached request.

The **Every turn** figure recurs with each message, the **When invoked** figure applies when skills or agents load, and the forced reload affects a single request.